**How to answer a `modernize-review` session**

The `modernize-review` command of the code-modernization plugin for Claude Code asks a person to judge the business rules mined from a legacy system. These steps follow a session from the reviewer's side.

1. **Note the count.** The command tells Claude to say first how many rules will be asked; allow about a minute per ten. When no rule is left, Claude is to say so and give the next command instead.
2. **Read each question.** Claude is told to ask with the AskUserQuestion tool, never chat text, with up to four rules per call and one question per rule. The header is the rule's id. The question gives the title, the plain-English statement, the Given/When/Then in one line, the cited lines as `file:line`, and the suspected defect or SME (subject-matter expert) question if the rule has one.
3. **Pick one of three options.** **Right** means the rule is correct and wanted. **Wrong, or not wanted** means it misdescribes the code, or the code does this today but should not. **Not sure** means it needs a discussion.
4. **Or type a note.** A note can say what is right or which question needs answering, and it is kept in your own words.
5. **Stop when you like.** The review ends when you say so.

To skip the pop-up for a rule, type the verdict in the request itself, for example `RULE-004 wrong: it truncates on purpose`. Such verdicts are recorded as given. In a headless run, where the tool is absent and no verdicts were typed, the command tells Claude not to guess: every rule stays unreviewed, and Claude says so.